**Design note: building batch requests in the Claude API Ruby SDK**

Message Batches let an application hand the Claude API many message requests in one submission. This note records three rules that a Ruby request builder should follow.

*Shape of a request.* `client.messages.batches.create` receives `requests:`, an array of hashes. Each hash pairs a `custom_id` with `params`, and `params` carries what the message needs. A builder can map application records onto that shape:

```ruby
requests = articles.map do |id, body|
  {
    custom_id: id,
    params: {
      model: :"claude-opus-5-6",
      max_tokens: 16000,
      messages: [{ role: "user", content: "Summarize: #{body}" }]
    }
  }
end

batch = client.messages.batches.create(requests: requests)
```

Here `articles` is the application's own hash of string IDs to article text.

*Hashes, not helper classes.* The `params` of a batch request take neither a `BaseTool` nor a `BaseModel` class, two class types from the Ruby SDK. The builder must pass hashes in their place. An application that already describes a structure as such a class doesn't need to rewrite the schema by hand: calling `.to_json_schema` yields the class's schema, which then goes into the hash.

*Placement of beta flags.* When a batch relies on a beta feature, the call moves to the beta namespace, `client.beta.messages.batches`. The `betas:` argument is passed beside `requests:`, as a sibling keyword on the create call. A builder can therefore keep the list of betas with the code that submits the batch.